Building the endpoint that signs assertions for a self-hosted Claude Managed Agents server means handling a `POST` and answering with status `200` and this JSON:

```json
{ "assertion": "<signed JWT>", "reuse": "session" }
```

The incoming body identifies what needs a short-lived model gateway token:

```json
{
  "version": 1,
  "purpose": "inference",
  "session": { "id": "sesn_...", "agent_id": "agent_...", "environment_id": "env_..." },
  "principal": { "issuer": "https://login.example.com/oauth2/default", "subject": "00u1a2b3c4d5e6f7g8h9" },
  "request_id": "req_..."
}
```

Unknown fields should be skipped, not treated as errors. This endpoint is the assertion callback of the `oauth_exchange` credential supplier, and its address goes in `inference.credentials.assertion.url`.